Claude Managed Agents on Amazon Bedrock launched in beta on December 1, 2026. In this offering, AWS is the operator of the service and is also the party that bills for usage. Access is controlled through AWS IAM. A developer planning to use Claude Managed Agents on Bedrock therefore handles both permissions and billing on the AWS side.